**Q: When does ncr-writeup split things up and when does it combine them? I'm thinking of several customers, or several defects on one part.**

The `ncr-writeup` skill in Claude for Manufacturing splits by customer and combines by part. When suspect parts shipped to more than one customer, each customer gets separate containment and a separate notification, and the rule is "Never merge." Those notifications are drafts that a person sends.

Multiple defects on a single part go the other way. They are written as one nonconformance report (NCR) carrying multiple findings, not as several NCRs. The one exception is when the customer's template requires otherwise, in which case the template decides how the defects are recorded.